`DISABLE_INTERLEAVED_THINKING` is a Claude Code environment variable that, when set to `1`, prevents Claude Code from sending the interleaved-thinking beta header. It is useful when your LLM gateway or provider does not support interleaved thinking. Exporting it in a shell before launching `claude` applies it for that terminal session:

```bash
export DISABLE_INTERLEAVED_THINKING=1
claude
```